**What did Jumpcut's founder say about why Claude suited screenplay analysis better than the alternatives?**

Kartik Hosanagar, Chairman and Founder of Jumpcut, opened his explanation with "In storytelling, subtext matters." In Anthropic's case study, which describes Jumpcut's ScriptSense product running on Claude 3 Opus, he said other foundation models required significant prompt engineering and still couldn't capture the nuances that made a script unique. His comparison was direct: "Claude analyzes scripts more effectively and produces work that sounds more human, all with significantly less prompt work." This is Hosanagar's own assessment from Jumpcut's experience building its script coverage tool.